`sessions.events.stream(session.id)` should be opened before `sessions.events.list(session.id)` whenever a TypeScript client connects or reconnects to a Claude Managed Agents (beta) session. With the live stream already open while history is read, no event falls between the two. Between those calls, the reference custom tool loop checks `sessions.retrieve(session.id)` and breaks out if the status is `terminated`. Here `track` is the loop's event handler, and the lines sit inside a `while (true)` reconnect loop.

```typescript
stream = await sessions.events.stream(session.id);
if ((await sessions.retrieve(session.id)).status === "terminated") break;
for await (const event of sessions.events.list(session.id)) track(event);
```